Beatriz administers developer tools and is preparing to roll out Claude Code. Two questions come up in her review. She wants to know whether a person clicking "approve" is the only safeguard, and whether a team that adds its own allowed commands will wipe out the defaults.

On the first point, Claude Code's permission system has several layers: prompt-injection detection, static analysis, sandboxing and human oversight. Human approval is one of the four. Sandboxing is off by default and may be disabled by an organization's policy, so Beatriz should check its status for her workspace.

On the second point, a small set of safe commands is pre-approved out of the box. Everything a team adds through `/permissions`, the command for pre-allowing common safe commands, is additive to that baseline. Teams therefore only need to list the extra commands that they want allowed.